Amara joined a hardware distributor's legal team recently and has ten minutes before her next meeting. A setup interview wants her to describe the business, and she would rather not write an essay.

She doesn't need to. Part 1 of the cold-start interview in the privacy-legal plugin (Anthropic's claude-for-legal repository) is titled "What kind of privacy shop is this?" and takes 2-3 minutes. It begins by asking what the company does, which the skill calls "the single most important context", because a SaaS vendor's, a hardware distributor's and a services firm's playbooks are completely different.

Amara can paste a link to the company website, its "about" page, its Wikipedia article or its latest 10-K. She can also give one sentence on what is sold, to whom, and how: direct sales, channel, marketplace or subscription.